Ben's conference-planning assistant sometimes checks the news and sometimes answers from memory, and he cannot tell why. His workaround has been to compare logs of calls and guess at the logic.

Extended thinking combined with tool use in the Claude API gives him direct visibility. With Claude Sonnet 5.5, the thinking blocks show how the model decides between a tool and its internal knowledge, how it works through multi-step tasks with several tool calls, and how it interprets tool results. He enables readable reasoning with these Python SDK arguments, where `tools` is his tool list:

```python
thinking={"type": "adaptive", "display": "summarized"},
tools=tools,
```

The `"summarized"` value matters because the default, `"omitted"`, returns empty thinking text. Using thinking and tools together can increase token usage and response time, and thinking tokens count toward `max_tokens`. Earlier thinking blocks must go back unchanged with each tool result.